**First-day checklist for a Claude content moderation build**

These steps come before any moderation prompt is written.

**1. Confirm which problem you have.** If the goal is to judge what users publish in your application, such as comments or posts, you are moderating user-generated content and this checklist applies. If the goal is to moderate how users interact with Claude, turn instead to Anthropic's guidance on mitigating jailbreaks and prompt injections, which treats that separate topic.

**2. Read an existing implementation.** The content moderation recipe in the Claude Cookbook demonstrates one way to implement moderation with Claude. It is at https://platform.claude.com/cookbook/misc-building-moderation-filter.

**3. Write examples on both sides of the line.** Collect content that should be flagged and content that should be left alone. On a social media platform, "I hate Mondays." is an allowed comment, while "Congratulations! You have won a $1,000 gift card. Click here to claim your prize!" is a disallowed one.

**4. Add the hard cases.** Include edge cases and challenging scenarios, the kind that a moderation system might have trouble handling effectively.

**5. Derive categories from the examples.** Once the examples exist, review them and turn what you find into a well-defined list of moderation categories, which are names for the types of content considered unsafe. The order is examples first and categories afterward.